**Forcing sandbox mode for Claude Code across an organization**

To require sandbox mode on every developer's Claude Code client, an administrator gives the managed setting `sandbox.enabled` the value `true`. Claude Enterprise has a native UI for this control; Claude Console (API) does not, and relies on MDM (mobile device management) or configuration management to push it. The two managed delivery channels don't merge: if server-managed settings from the admin console deliver any keys, a device's `managed-settings.json` is ignored entirely, so the key must be in the active source. `/status` shows which source that is.

```json
{ "sandbox": { "enabled": true } }
```